An endpoint administrator deploys one Claude Code settings file across the whole fleet. Soon the Windows users report that their Cowork tasks in Claude Desktop fail with the message "Sandbox required but unavailable".

The cause is a pair of Claude Code managed settings. On Windows, `sandbox.enabled` together with `sandbox.failIfUnavailable` makes Cowork tasks fail with exactly that error. The keys affect Cowork (local mode) because it runs Claude Code on the member's computer, so managed settings meant for the terminal apply to Cowork tasks as well.

To confirm the cause, the administrator looks for both keys in the `managed-settings.json` file on an affected Windows computer, or in the Claude Code policy from the device management tool. Server-managed settings delivered from claude.ai never reach Cowork tasks. These keys stop applying to Cowork if the Claude Desktop policy sets `requireCoworkFullVmSandbox` to `true`.